An engineering manager, Rafael, is reviewing a proposal for an internal coding agent and has two questions. What is this thing able to do? How closely will a person be watching it?

The Claude Agent SDK, for Python and TypeScript, answers them with two different controls. Tools determine what the agent can do: `Read`, `Glob` and `Grep` support read-only analysis, while `Read`, `Edit`, `Bash`, `Glob` and `Grep` together give full automation. Permission modes determine how much human oversight is wanted, and `acceptEdits`, for example, auto-approves file edits.

Rafael should check how the proposal sets each one. A tool set limits the built-in tools only when passed as the `tools` option, whereas `allowedTools` (Python `allowed_tools`) merely pre-approves. The mode is set through `permissionMode` in TypeScript or `permission_mode` in Python, on the same options object.